**Avoiding a stalled conversation when a tool is slow**

Picture a report-generation tool that takes a long time to return. Rather than holding the Messages API conversation until it completes, your application can acknowledge the call at once with a `tool_result` block whose `status` is `"running"`, then deliver the report later while Claude proceeds with other work. Not every model or platform allows this; a model's `capabilities.async_tools.supported` value in the Models API answers the question on the Claude API. The feature, released December 9, 2026, is async tools.